**Q: I sign in to Claude Code through a Claude apps gateway. I'd actually like Anthropic to get my error reports and survey ratings, since I run into odd bugs now and then. Where's the toggle to switch them back on?**

There is no such toggle. On a signed-in Claude apps gateway session, the gateway credential itself turns off three flows from Claude Code to Anthropic: usage analytics, error reporting, and survey ratings (your answers to the "How is Claude doing this session?" prompt). Because the credential is what disables them, no setting re-enables them, and there is nothing in `settings.json` for you to change. All three stay off while the session is signed in through the gateway.